**Where Claude in Chrome gets its context**

An assistant acting in a browser needs to know what a site contains and what the user means. Claude in Chrome, Anthropic's extension for Google Chrome on paid plans, draws on several kinds of context.

Some knowledge is built in. Claude knows how to navigate popular platforms, including Slack, Google Calendar, Gmail, Google Docs, and GitHub. On these sites a brief command such as "schedule a meeting" or "update the doc" is enough, with no detailed step-by-step instructions.

The current website supplies a second kind. Contextual suggestions are prompt ideas and helpful tips based on the site being visited, and they give the user a starting point.

Context can also span pages. Claude manages several browser tabs simultaneously through a designated tab group. Once the user drags tabs into that group, Claude can see and interact with all of them at once, which removes the manual tab switching otherwise needed to gather information.

Pictures help where words are slow. A user can upload an image or capture a screenshot of a specific screen region to indicate an exact button, field, or detail, which is quicker than describing a complex layout. An image can also be the material of the task: hand it to Claude and say where to upload it, whether as part of an expense report, a form attachment, or a picture upload.

Developers get a technical view as well. Claude can read browser console output, covering errors, network requests, and DOM state (the page's current structure), so issues can be identified and debugged without leaving the browser.